**Q: In code review I approved a Claude API latency change without running evals because it "adds no cost". Was that reasonable?**

I'd reopen that review. In Claude API latency work, "adds no cost" is a statement about dollars and nothing else. It tells you the change doesn't make you pay more. It doesn't tell you the responses stay the same.

No latency change can be assumed free, safe or unable to alter the answers until the project's eval, your quality test suite, confirms it. Run the eval with the change in place and check that quality held. If there's no eval to run, treat the change as a proposal and mark its timings "quality not checked".